A controller at a crypto fund has been given a batch of suggestions for collapsing repetitive ledger activity into summary entries. She wants to accept some and reject others without retyping their names.

The tres-rollup-rules skill in the TRES Finance plugin for Claude Code covers this in Step 3b. A rollup rule consolidates repetitive sub-transactions into one entry per day or month. The skill tells Claude to present the proposed rules in chat as a numbered markdown table, one row per rule, so that she can approve by number.

The columns are `#`, Rule Name, Wallet (id), Asset / Platform, Direction, Filter, Volume (sub-tx / tx), Interval and Validated Impact. A priority hint depends on the sub-transaction count: HIGH for more than 1000, MEDIUM for 200–1000 and LOW for fewer than 200. A proposed rule covering 1,240 sub-transactions would be marked HIGH.